**Three ways the Clio plugin for Claude handles documents, compared**

The Clio plugin works with legal documents in three distinct ways: it reviews many at once, it checks the citations in one, and it writes new ones. They differ in what goes in and what comes out.

| Function | Input | Action | Result |
|---|---|---|---|
| Review at scale | A set of contracts or filings | The same questions are asked of every document | A review table |
| Citation check | A document that the user supplies | The cited authorities are verified | Checked citations |
| Drafting | Research | The research is turned into a document | A memo, letter, clause or motion |

**Review at scale** suits repeated questions. The review table has a fixed layout in which each document occupies one row and each question occupies one column. Twenty contracts and four questions would therefore give a table of twenty rows with four question columns.

**Citation checking** starts from an existing text. The user provides the document, and the plugin verifies the authorities that it cites.

**Drafting** is the function that creates new documents. A draft can be revised in conversation with Claude and then exported in either of two formats, Word or PDF.

Eight tools in the plugin concern documents: `attach_document`, `get_file_status`, `show_documents`, `list_collections`, `read_review_table`, `list_output_documents`, `get_output_document` and `export_document`.